# Questions and Answers: Reading an LSEG `/macro-rates` Dashboard

These answers describe the dashboard specified by `/macro-rates`, a command in the partner-built LSEG Financial Analytics Plugin in the GitHub repository anthropics/financial-services.

**What appears at the top?**
The overall macro-rates assessment comes first. It runs two to three sentences, and the command tells Claude to lead with it before going through the components.

**What follows the assessment?**
Five detailed components, each under a clear label: a macro summary table, the yield curve with slope metrics, the real rate decomposition, a swap spread table and the historical context.

**How are the swap spread figures produced?**
Claude is instructed to call the LSEG tool `ir_swap` in two stages, listing and then pricing. A swap spread is the swap rate minus the government yield at the same tenor, or maturity.

**Which maturities does the swap spread table cover?**
Swaps are priced at 2Y, 5Y and 10Y, and a spread is computed at each one.

**What are the spreads used for?**
The command asks Claude to assess financial conditions in the swap spread step.

**Where does the historical context come from?**
It comes from `tscc_historical_pricing_summaries`, which Claude is told to call for the benchmark yield RIC, the code that identifies the instrument. The period covered is the timeframe that the user selected.

**What does the historical part say about current yields?**
It places them within their historical range and states the direction of the trend.